**What code needs in order to run a tool call from Claude**

To carry out a function call that Claude requests through the Claude API, an application needs to know which function is wanted and with what arguments. Claude's response supplies the function name (for instance "get_current_datetime") and the input parameters as a dictionary. It also supplies an ID, which serves to track that particular call. All three items arrive in one block of the assistant message's `content` list, marked with the type designation "tool_use". That block is the ToolUse block.